# Worked example: handing stalled approvals to Claude Tag

Priya runs a feature launch from a Slack channel. A design review for the feature has received no comments, and a related pull request is waiting on a reviewer. Her team uses Claude Tag, so she can assign work to Claude with an `@Claude` mention.

Claude can follow an approval until it closes, whether the item is a design review, a pull request or a contract held by legal. While following it, Claude nudges when the review stalls and posts when the state changes.

## The design review

Priya replies in the thread where the review is being discussed:

```text
@Claude every weekday, check the design review discussed in this thread. If it's gone two weekdays with no reviewer reply, nudge them here; when an approval lands, post that it's done. Done means approved, not just commented on.
```

The last sentence matters. An approval-chasing prompt should define what "done" covers, and Priya's version establishes that a reviewer's comment does not finish the task. Only an approval does.

## The pull request

The second item has a prerequisite. A code connection such as GitHub is how Claude checks pull request and review state. It is optional for project tracking as a whole, but code approvals can't be chased without it. Priya's channel already has GitHub connected, so she can write a similar weekday follow-up for the pull request, again stating what done means. The schedule adds no setup work, because scheduled follow-ups on repositories use that same GitHub connection.